A contractor integrating Claude into a warehouse's shift-handover tool is handed a sample request for Amazon Bedrock's `bedrock-runtime` endpoint. The model value has an extra word at the front that he is tempted to delete:

```text
global.anthropic.claude-opus-5-5
```

He should keep it. On `bedrock-runtime`, a Claude model is called with an inference profile ID. That ID has two parts: a prefix, and the base model ID that follows it. In the sample, `global.` is the prefix and `anthropic.claude-opus-5-5` is the base model ID. Another prefix of this kind is `us.`.

Before trading one prefix for another, or reusing this one with a different model, he should look up that model's prefixes. They are listed under API model IDs on the page for Claude on Amazon Bedrock (`bedrock-runtime`).